# Decision guide: which Anthropic Go SDK release first had the feature you need?

A Go project pinned to an older release of anthropic-sdk-go can use this guide to find where a capability appeared. Pick every row that applies and compare the highest version with the one you have.

| You want | First release | Date |
|---|---|---|
| Auto mode tool permissions for Managed Agents | 1.72.0 | 2026-09-10 |
| Public GitHub repositories mounted in Managed Agents sessions without an `authorization_token` | 1.72.0 | 2026-09-10 |
| The web_fetch tool error code `content_too_large` | 1.72.0 | 2026-09-10 |
| `url_sources` on the web fetch tool | 1.73.0 | 2026-09-15 |
| A client for Claude on Microsoft Foundry | 1.74.0 | 2026-09-18 |
| `HandleItem` continuing a lease that another process started (environments) | 1.74.0 | 2026-09-18 |
| `claude-opus-5-5`, inline tool definitions and MCP tool-list pinning (beta) | 1.75.0 | 2026-09-22 |
| `claude-sonnet-5-5` | 1.76.0 | 2026-09-28 |
| The `between_tools` thinking type | 1.76.0 | 2026-09-28 |

MCP stands for Model Context Protocol.

**If models drive the choice,** the two additions were six days apart. Opus 5.5 support came in 1.75.0, and Sonnet 5.5 needed the next release, so 1.76.0 was the first to name both.

**If web fetch drives it,** the error code and the `url_sources` option did not ship together. A project on 1.72.0 had `content_too_large` but still lacked `url_sources`.

**If Microsoft Foundry drives it,** nothing before 1.74.0 included that client.